An application on a Microsoft Foundry deployment hosted on Azure is limited to basic page and PDF retrieval, so the version for it is `web_fetch_20250910`. Cache bypass, response inclusion and dynamic filtering (code-based trimming of fetched content) are unavailable there. A Foundry deployment hosted on Anthropic supports all versions of the web fetch tool. Outside Foundry, the tool works with or without dynamic filtering on Claude Platform on AWS, the Claude API, and Claude Models on Google Cloud (Anthropic managed).